**Q: What permissions does an app need to list, open, delete and reassign conversations in Zoom Revenue Accelerator?**

Each action has its own OAuth scope, as laid out in the granular scopes reference of the Zoom plugin, a partner-built Claude plugin in Anthropic's knowledge-work-plugins repository. Revenue Accelerator scopes begin with `zra:`. Listing conversations uses `zra:read:list_conversations`. Getting conversation information uses `zra:read:conversations`. Deleting a conversation by its ID uses `zra:delete:conversations`. Changing a conversation's host ID to a new host ID uses `zra:update:conversation_host`. Every one of the four also comes in an `:admin` form:

```
zra:read:list_conversations:admin
zra:read:conversations:admin
zra:delete:conversations:admin
zra:update:conversation_host:admin
```

Watch the spelling: the read and delete scopes use the plural `conversations`, while the host scope uses the singular in `conversation_host`.